**Update or delete: taking over a duplicate Claude Tag credential**

Whether to update or delete a conflicting Bundle credential depends on its type. A matching type allows an update: write your secret and settings onto the existing credential, and set every optional field you don't use to `null`. A credential you had been updating can then be removed. A differing type requires deleting the existing credential, which is irreversible, and sending your request again, with the possibility of a different error. This choice arises in the Claude Tag API (beta, only for Claude Enterprise organizations) after a status `409` with code `credential_already_exists`.